One person can open your desktop app, begin signing in, and pass the link to a second person. If the second person approves and your server relays the callback's result to the waiting app, for example through polling, the first person is now signed in as the second. Checking `state` doesn't catch this, because a match reveals nothing about who gave approval. Sign in with Claude, a beta service, handles waiting apps by having the originating device finish the sign-in, so your back end must not relay it.